**Usage credits and Claude Code**

Usage credits on paid Claude plans (Pro, Max, and Ultra) cover Claude Code terminal usage as well as Claude conversations. These credits are a purchased balance, billed at standard API rates, that keeps requests working after a plan's included limits are fully used. Activity in the two interfaces is added together: the combined usage from chatting with Claude and from working in Claude Code counts toward the limits.